**Subagents and session cost on Claude Fable 5.2**

Subagents can account for a large part of what a session costs, and Claude Fable 5.2 can start them to review its own work. Anthropic observed this in an agentic coding product at higher effort levels, such as `xhigh` and `max`. On the same tasks, Claude Fable 5.1 didn't start subagents for review, so cost expectations formed on the earlier model may not include this activity.